**Changes that stop at the messages cache**

Some edits to a Claude API request cost only the cached conversation. A support bot with a long system prompt and many tool definitions can receive an image or altered message text and keep both its tools cache and its system cache, while the messages cache is invalidated. A breakpoint on the last system block covers tools and system together, and that entry stays readable. Three kinds of change behave like this under prompt caching: images, message content and `tool_choice`.